**Q: New here. I picked my export file and got "Couldn't unpack this export" with `UNPACK_FOLDER_BLOCKED` below it. What does that mean?**

It means the app couldn't use the folder where it unzips your file. When you choose an export file to import, Claude Desktop on third-party (3P) unzips it into a folder named `import-bundles` inside your application-data directory. If the app can't use that folder, for example because your account can't open it, the import wizard shows **Couldn't unpack this export** with the code `UNPACK_FOLDER_BLOCKED`.

Wait a moment, then choose the file again. If the message comes back, ask your administrator to fix the error. Their fix involves deleting `import-bundles` on your device while the app is quit.